Pasted into a config file a year ago, one Admin API key now powers three scripts at an event-ticketing company, and a developer is about to reuse it for a fourth that collects Claude spending each hour.

A service that calls the Usage and Cost Analytics API (beta) with an Admin API key should have its own key instead. That key belongs in a secrets manager and should be rotated regularly. For a Console Admin API key, setting a key expiration when the key is created enforces the rotation.

Because the ticketing company has a Claude Console organization, it has a second option: a Workload Identity Federation rule with the `org:admin` scope. Under that rule, the collecting service gets short-lived tokens, and there is no long-lived key to leak.